**Q: Go developer here. Can I get Anthropic's `ant` CLI through the Go toolchain, and are there gotchas?**

You can install it from source, with two things to check. First, your toolchain must be Go 1.26.11 or later. Then run:

```bash
go install github.com/anthropics/anthropic-cli/v2/cmd/ant@latest
```

Second, the binary lands in `$(go env GOPATH)/bin`. If that directory isn't on your `PATH` yet, add it:

```bash
export PATH="$PATH:$(go env GOPATH)/bin"
```

With `ant` available, `ant auth login` signs you in for local development with Claude Managed Agents (beta) on the Claude API. If your Go version is older, the curl script (macOS, Linux, WSL) and Homebrew (macOS) are the other install routes.